**I'm trying to get better at programming, but when Claude Code writes everything I learn nothing. Is my only option to stop using it?**

You can keep using it and select the Learning output style, one of the built-in instruction sets that shape Claude's behavior for a Claude Code session. With Learning active, Claude explains the choices it makes and deliberately leaves small pieces of code for you to write. It marks each spot with a `TODO(human)` comment, then waits until you say you're done before continuing. Pick this style when you want hands-on coding practice and still need the task to get finished.